**How to set up continuous monitoring in Claude Security**

These steps describe Anthropic's Claude Security as released in public beta for Claude Enterprise customers on October 21, 2026.

1. **Enable the product.** An admin turns on Claude Security in the admin console and sets who on the team can access it. Role-based access controls let the admin decide who can view projects, who can triage findings (the issues that scans report), and who can create projects.
2. **Create a project.** One project can hold multiple repositories. Placing services that depend on each other in the same project lets Claude catch issues that live between them, such as a backend trusting input that a client was supposed to validate.
3. **Connect the repositories.** Use the Claude GitHub app, which also covers GitHub Enterprise Server. For GitLab and other Git providers, use an access token.
4. **Choose the branch and scope** for each repository.
5. **Add context to the project's knowledge base.** Describe how the code is deployed, which security policies apply, and anything a new security engineer on the team would need to know. This information helps Claude Security skip risks that the environment already handles.

With the repositories connected, Claude runs a deep baseline scan. It then scans changes regularly, based on their risk and complexity, so the list of findings stays close to the current state of the code and nobody has to schedule the next scan.